**`between_tools` thinking on a `fallbacks` entry: allowed?**

No. In server-side fallback (beta header `server-side-fallback-2026-07-01`), an entry may have a `thinking` key, but `between_tools` is not a type it can take.

The type can still be on the original request, and one pairing has defined behavior. If a Claude Sonnet 5.5 request using `between_tools` is refused and Claude Sonnet 5 takes over, that attempt runs with thinking turned off:

```json
"thinking": {"type": "disabled"}
```

Claude Sonnet 5 then returns no thinking text for that attempt, so any code that displays or logs thinking should cope with finding none.